**Q: New to Claude Code self-hosted environments. Before I start a runner for a queued session, can I find out who requested it?**

Yes, in the `spawn-runner` hook. This hook runs on the orchestrator before any runner exists for a queued session, and it receives the creator identity in plain environment variables such as `CLAUDE_RUNNER_ACCOUNT_EMAIL` and `CLAUDE_RUNNER_ACCOUNT_ID`.

The hook never verifies the session token, the signed JWT that sessions get in `CLAUDE_CODE_SESSION_ACCESS_TOKEN`. Its variables suit orchestrator-side decisions such as selecting a machine image. A downstream service that needs independent cryptographic proof should verify the session token instead. Self-hosted environments are in public beta on Team and Enterprise plans.